The next run time of a looping job appears directly in the session list for Claude Code users who run PR (pull request) babysitters, dashboard updaters and similar repeating work. Anthropic named this management of long-running agents as one pattern it had seen from early users of agent view, the Claude Code feature it introduced in May 2026.